**What does /draft-response tell Claude never to put in a customer message?**

The skill, part of Anthropic's customer-support plugin, has a "DON'T" list of six items. Corporate jargon and buzzwords are out, with "synergy", "leverage" and "paradigm shift" given as examples. Blame must not be deflected to other teams, systems or processes. Passive voice must not be used to avoid ownership, as in "Mistakes were made". Unnecessary caveats or hedging that undermines confidence should be left out. People should not be CC'd unnecessarily; only those who need to be in the conversation are included. Exclamation marks are limited to one per email at most, if any.